The Fallback with fast mode reference on Claude Platform addresses requests that use fast mode and may also fall back, meaning that another model takes over after a refusal. It answers which speed a fallback attempt runs at. It also specifies what to set for each way of falling back, so a developer looks up the settings that correspond to the fallback approach used in the application.